A procurement lead at a hotel chain finds a list of requirements written by enterprise practitioners of the Model Context Protocol (MCP). He considers telling his engineers that these are now mandatory parts of the standard and that every server they build has to meet them.

He would be overstating their status. The MCP Enterprise Interest Group (Enterprise IG) is an Interest Group, and as such it does not produce binding deliverables. Its use cases, problem statements, and functional and non-functional requirements are all non-binding. The items on its deliverables list are planned discussion outputs.

He can read the material as a record of gaps that enterprises meet when deploying MCP in production. Concrete changes to the specification are driven through the appropriate Working Groups, which receive the Enterprise IG's recommendations as input.